Forward multiples in the Valuation Snapshot of the Equity Research Tear Sheet are mandatory whenever the tools provide them, under the S&P Global tear-sheet skill in anthropics/financial-services. The skill's reasoning is that analysts value companies on forward earnings, so showing only trailing multiples when forward data exists is "a significant gap." If forward multiples aren't available, the table shows trailing values only and carries the note "Fwd estimates N/A."